Pet owners on an animal adoption site notice that the bio for a shy greyhound describes a playful kitten. The PHP script behind the bios submits all animals to Claude together, then pairs the first result with the first animal, the second with the second, and so on.

Position is the bug. With the Message Batches API, which processes a group of message requests, the Claude PHP SDK's `resultsStream()` returns entries in any order. Each result has to be matched to its request by the ID given at creation, which appears on the result as the property `customID`:

```php
foreach ($client->messages->batches->resultsStream($batch->id) as $entry) {
    if ($entry->result->type === 'succeeded') {
        $bios[$entry->customID] = $entry->result->message;
    }
}
```

For this to work, each request needs its label under the key `customID` or `custom_id`, such as `'customID' => 'animal-42'`. A key spelled `customId` is sent as written, and that request has no `custom_id`.